The developer of a museum audio-guide writer renamed her live app last week and confirmed the change in a dialog box. Today, with the approval still pending, she swapped the logo, and it saved instantly with no prompt. She suspects a bug.

This is how a Linked billing app (Claude Platform OAuth, beta) behaves while its status is **Testing**, **In review**, or **Not approved**, including a live app whose change is in review. Edits to the name or homepage (**Appearance** tab) or redirect URIs (**Settings** tab) save with **Save changes**, and a logo change saves on upload or removal. The Claude Console shows no confirmation dialog, and the status stays the same. During a review, the edit replaces what Anthropic reviews, so Anthropic now assesses her app as edited, new logo included.